A job interview practice coach alternates questions and answers, adding two blocks per turn and never editing what came before. Its developer built a routine that summarizes old turns to shrink the bill and would rather send the full transcript.

Prompt caching in the Claude Messages API suits this append-only shape. Setting `cache_control` on the final block of each request writes an entry there; since earlier content never changes, the next request's lookback finds that write. This works only while each turn adds fewer than 20 blocks, because the lookback window is 20 blocks. Automatic caching moves the marker to the last cacheable block for you, as in the Python SDK:

```python
client = anthropic.Anthropic()

response = client.messages.create(
    model="claude-opus-5-6",
    max_tokens=1024,
    cache_control={"type": "ephemeral"},
    system="You are an interview practice coach.",
    messages=transcript,
)
```

On Amazon Bedrock (`bedrock-runtime`), the top-level field returns a 400 error, so mark the final block explicitly there.